**Q: I run a law school clinic and just installed Anthropic's legal-clinic plugin. How long does the first setup take, and what will it ask me?**

The setup is the `/legal-clinic:cold-start-interview` skill, part of the legal-clinic plugin in the GitHub repository anthropics/claude-for-legal. Its opening describes it as a one-time setup of ten to fifteen minutes. It asks about your practice areas, your jurisdiction and how you supervise students. After that it asks you to point it at your clinic handbook and any filing guides or local court rules you give students.

What it learns feeds `/ramp`, the onboarding command that students run at the start of each semester, and every other command in the plugin.